**Q: Say something goes wrong at 2 a.m. My understanding is that an admin can cut off Claude Cowork connectors for everybody at once, even mid-session. True?**

True. Claude Cowork's Organization settings have a single toggle that disables connectors for every user simultaneously, active sessions included. Enterprise plans add two narrower options on the same control surface, so you can act before going to zero. RBAC (role-based access control) lets you pull access from specific groups while others keep running. Per-connector controls let you disable write operations on one integration without touching the rest of the deployment. Jason Clinton, Anthropic's Deputy CISO, says in his CISO's guide to agentic AI that the right incident response plan has all three layers mapped out before you need them.